Kenji builds developer tooling and reads that a proposed change to the Model Context Protocol (MCP) got the green light. He goes looking for a finished working example of it, finds none, and wonders whether the news was wrong.

The status of the proposal can explain the gap. MCP handles major changes through Specification Enhancement Proposals (SEPs), and a SEP marked Accepted has been accepted but is still awaiting its reference implementation. Approval without a completed implementation is exactly the state that this status describes.

Kenji can look the proposal up in the SEP index, or by number at `/seps/<number>`, and read its status. SEP-3398, Release Cycle Updates, created 2026-09-17, is listed as Accepted, for example. If his proposal shows Accepted too, the reference implementation is still pending; a SEP with its reference implementation complete is marked Final.